`/v1/organizations/rbac_groups` is the Admin API path for groups in a Claude Enterprise (claude.ai) organization. On that path, `GET` lists the groups and `POST` creates one. On `/v1/organizations/rbac_groups/{rbac_group_id}`, `GET` reads a group, `POST` renames it and `DELETE` deletes it. Reading groups also shows the custom roles attached to each. Claude Console organizations do not have these endpoints.